**Q: I write PowerShell daily but haven't done a Claude Desktop status line before. How do I read the session data, and how do I get colored text out?**

Claude Desktop on third-party (3P) sends the status line program one line of JSON on standard input and shows the first non-empty output line above the message box. In a `.ps1` script, which runs in Windows PowerShell, read that line, convert it, and build ANSI color codes from the escape character:

```powershell
[Console]::OutputEncoding = New-Object Text.UTF8Encoding $false
$line = [Console]::In.ReadLine()
$session = $line | ConvertFrom-Json
$esc = [char]27
$yellow = $esc + '[33m'
$reset = $esc + '[0m'
Write-Output ($yellow + '82%' + $reset + ' of $500 used this month')
```

Fields are then available as properties, such as `$session.model.display_name`. Handle a missing `model` or `cost`, since fields with no value are left out. Code `33` shows yellow and `0` returns to the default gray. The numbers here are fixed placeholders.